`claude-sonnet-4-5-20250929` was deprecated on September 30, 2026 and retired on November 30, 2026 on Anthropic-operated platforms. `claude-opus-4-1-20250805` was deprecated on June 5, 2026 and retired on August 5, 2026. `claude-opus-4-20250514` and `claude-sonnet-4-20250514` were both deprecated on April 14, 2026 and retired on June 15, 2026. Retired Claude models are unavailable, so requests to them fail. Partner-operated platforms such as Amazon Bedrock keep separate schedules.